Two institutions, Choice Financial Group and Column N.A., Members FDIC, provide the banking services behind Mercury. A user checking who the bank is before linking an account to Claude can find this in the disclosure on the Claude marketplace listing for the Mercury plugin, which also states that Mercury itself is a fintech company rather than an FDIC-insured bank.